**`eager_input_streaming` on Amazon Bedrock**

`eager_input_streaming` is the field associated with Claude's fine-grained tool streaming. Anthropic's docs list it for all models on Amazon Bedrock, yet older Bedrock deployments have returned a 400 on it: Claude Opus 4.5 and 4.6, Claude Sonnet 4.0 and 4.5, and Claude Haiku 4.5. The feature itself is generally available on the Claude API, Claude Platform on AWS, Bedrock, Google Cloud Vertex AI and Microsoft Foundry.